A Mac user may find that an auto-open preference chosen in Claude for Excel has not carried over to Claude for Word, because macOS gives every Office app separate storage. Windows can also split storage between two Office apps, and a second device or browser does not receive the choice either. The cause is that Claude for M365 keeps this preference in local storage, so it holds only where that storage is in use. The preference in question is the **In files where you've opened Claude** switch under **Auto-open Claude** in the add-in's settings.